**Checking Bedrock memory stores from the command line**

With `AWS_REGION`, `AWS_ACCESS_KEY_ID`, `AWS_SECRET_ACCESS_KEY` and `AWS_SESSION_TOKEN` set in the shell, one curl command fetches a page of Claude memory stores from Amazon Bedrock:

```bash
curl https://bedrock.$AWS_REGION.amazonaws.com/anthropic/v1/memory_stores \
    -H 'anthropic-version: 2026-10-21' \
    -H 'anthropic-beta: managed-agents-2026-04-01' \
    --aws-sigv4 "aws:amz:$AWS_REGION:bedrock" \
    --user "$AWS_ACCESS_KEY_ID:$AWS_SECRET_ACCESS_KEY" \
    -H "x-amz-security-token: $AWS_SESSION_TOKEN"
```

The region variable appears twice, once in the hostname and once in the SigV4 signing string. No query parameters are included, so the defaults apply. The beta endpoint being called here is List Memory Stores (Amazon Bedrock).